In Security posture results from the Compliance API endpoint, `attested_by` gives the user ID of whoever made an attestation, a person's recorded statement about a security control. The endpoint does not return the field everywhere. Where it does, the value is personal data, and it appears even for attestations made before you had access. Reading it takes both `read:compliance_org_data` and `read:compliance_user_data`, or `read:org_audit`.